# Code Review: Context Editing Configuration for a Search Agent

The change under review adds context editing, a beta Claude API feature, to a Python agent. It combines thinking block clearing (`clear_thinking_20251015`, which drops thinking from earlier turns) with tool result clearing (`clear_tool_uses_20250919`, which drops old tool results). The submitted edits were:

```python
edits = [
    {"type": "clear_tool_uses_20250919"},
    {"type": "clear_thinking_20251015"},
]
```

**Blocking: order.** Using both strategies together is supported, but `clear_thinking_20251015` has to come first in the `edits` array. Please swap them. A corrected call with explicit settings, where `messages` and `tools` are the agent's own:

```python
response = client.beta.messages.create(
    model="claude-opus-5-6",
    max_tokens=16000,
    messages=messages,
    tools=tools,
    betas=["context-management-2025-06-27"],
    context_management={
        "edits": [
            {
                "type": "clear_thinking_20251015",
                "keep": {"type": "thinking_turns", "value": 2},
            },
            {
                "type": "clear_tool_uses_20250919",
                "trigger": {"type": "input_tokens", "value": 50000},
                "keep": {"type": "tool_uses", "value": 5},
            },
        ]
    },
)
```

**Question: `keep`.** The original omitted it on the tool strategy, which leaves 3 tool use/result pairs after clearing. The oldest are discarded first. If the agent compares several recent searches, the value of 5 above retains more of them.

**Note: tool inputs.** The description says that calls and results both disappear. They do not by default. `clear_tool_inputs` is `false` unless set, so Claude's tool calls stay visible and only results are removed. Enable it if the call parameters should go too.

**Note: running calls.** The agent answers some calls with `status: "running"`. No tool result clearing option removes those calls or their results, so size estimates should include them.